The test call passed on the new link between Claude and a theater company's costume inventory, and the developer hopes to switch the wardrobe staff over silently overnight. A silent switch isn't possible when a Claude Enterprise MCP tunnel marked "This is a beta tunnel" is replaced. The new tunnel has a new domain, which gives each connector a new URL, so members must connect again.

The move has three parts. First, an Owner adds each connector that wasn't added during setup, and the old connectors stay in place. Next, members are asked to connect again. Last, once members have connected, an Owner opens **Organization settings > Connectors** and removes each custom connector that points at the old domain. The developer schedules an announcement to staff between the first part and the last.